**Q: On Windows, what happens if Claude Code tries a PowerShell `Remove-Item` on my home folder through a variable like `$HOME`?**

It gets blocked from version 2.1.359 on. Claude Code has a delete check for PowerShell, and the 2.1.359 release (January 5, 2027) extended that check on Windows. It now also blocks `Remove-Item` on these targets:

- `$HOME`
- `$env:USERPROFILE`
- the variables for system folders

A command such as this one is therefore stopped by the check:

```
Remove-Item $env:USERPROFILE
```

The change was specific to Windows and PowerShell, and its issue reference was anthropics/claude-code#111755. Run `claude --version` to see whether your installation includes it.